**Two stages of an eval system, compared: "Evals for subjective, stateful agents"**

The description of the Code w/ Claude 2026 session "Evals for subjective, stateful agents" tells its story in two stages. First a team built an eval (evaluation) system, and then that system evolved into something the description calls a "dev flywheel," short for development flywheel. The table sets the two stages side by side, as the session description reports them.

| | First stage | Second stage |
|---|---|---|
| What it is | A rubric-driven, replayable eval system | A development flywheel that evolved from the eval system |
| What real users contribute | Their projects, from which the system was built | Their dissatisfaction signals, which power the flywheel |

"Rubric-driven" means guided by a set of criteria, and "replayable" means able to be run again. A flywheel, in this figurative use, is a cycle that gathers momentum as it repeats.

The one figure in the description belongs to the first stage. For each model change, the eval system is said to deliver its signals in less than 6 hours. Those signals cover tokens, errors, latency, cost and quality.

Both speakers came from Descript: Ajay Arasanipalai and Yikai Zhu. They gave the session on May 7, 2026, between 11:30AM and 12:00PM, in San Francisco, where Anthropic held Code w/ Claude 2026, its developer conference.